Imagine a developer with a working Claude API application and a candidate replacement model. The developer wants to know which model answers more accurately, which gives higher-quality responses, and which copes better with edge cases, using the application's real prompts and data. Those performance results are then set against cost before deciding to upgrade or change models. The most important step comes first: building a good evaluation set, in the form of benchmark tests specific to the use case.